# Decision guide: which Cyber Verification Program approval fits a customer offering?

By default, Anthropic's Cyber Verification Program (CVP) allows internal use only. External use means security work for your customers, or a product they use. It needs a separate approval for each service or product, and you can apply in the Verification Portal only once your organization is approved for a CVP tier.

**Do your staff operate Claude and hand over reviewed results?** If the customer receives only finished deliverables that your staff reviewed, and never prompts the model or sees its raw output, the offering is a *managed service*. Applications are being accepted. Be ready to explain how the service runs, who operates the model, and what customers receive, and to name a security contact and the company officer who signs off, with that officer's title.

**Do customers use something you built for defensive work?** When they can neither direct the model nor see its raw output, the offering is a *constrained product*. Applications are accepted for Defense Access, the CVP tier for defensive work, and data retention is required to be on.

**Is it any other customer-facing product?** A product where customers can prompt the model is one example. These are *unconstrained products*, and approval for them is not yet available.

Whatever the type, services and products approved under the Anthropic Cyber Defender Partner Addendum must meet the Anthropic Cyber Defender Program Requirements.

**Warning:** Serving customers through a service or product without explicit approval violates the CVP terms and is grounds for removal from the program.